Claude Code's `/security-review` command identifies security issues in a codebase, and its findings can be acted on directly. Once issues have been identified, the developer can ask Claude Code to implement a fix for each one. Anthropic says that this keeps security reviews in the inner development loop, catching issues early, at the point when they are easiest to fix.